Working with email labels from Claude involves nine tools. Labels are managed with `create_label`, `delete_label` and `list_labels`. Adding a label is the subject of `label_message` and `label_thread`, and removing one is the subject of `unlabel_message` and `unlabel_thread`. Two further tools are `apply_sensitive_message_label` and `apply_sensitive_thread_label`. The whole set is part of the Gmail connector for Claude, whose tools are listed on its Claude marketplace page.